**Finding a mismatched `name` or an undefined frontmatter field**

Suppose the `name` in a skill's `SKILL.md` differs from its directory name, or the frontmatter includes a field that the Agent Skills specification doesn't define. One command reports every such problem in a list before you upload the skill to Claude. A skill with nothing wrong produces the line `Valid skill: ./my-skill` instead. With the separately installed `skills-ref` tool available, change to the parent folder of the skill directory and run:

```bash
skills-ref validate ./my-skill
```